**Sign-off meeting tomorrow on a customer-linked EFS workspace. What lasting effects and restrictions should I raise?**

Three points for Enterprise Frontier Safeguards (EFS) on Claude Platform:

- **Access Transparency:** it turns on permanently for the workspace as one of the changes that EFS makes.
- **The bucket:** the customer's Amazon S3 or Google Cloud Storage bucket is tied to your Anthropic organization from its first successful attach.
- **Protected health information:** EFS has a rule against it, which you should read, along with the other changes that EFS makes, before you create the workspace.

Also mention that the workspace's customer can't be changed or removed, and that attaching a customer's key is permanent. During the beta, talk to your Anthropic account team before you attach a customer's bucket.